**Linked billing: supported models**

Linked billing, a beta feature of Claude Platform OAuth on the Claude API, supports these 20 models:

- Fable: `claude-fable-5-2`, `claude-fable-5-1`, `claude-fable-5`
- Mythos: `claude-mythos-5-2`, `claude-mythos-5-1`, `claude-mythos-5`, `claude-mythos-preview`
- Opus: `claude-opus-5-6`, `claude-opus-5-5`, `claude-opus-5`, `claude-opus-4-8`, `claude-opus-4-7`, `claude-opus-4-6`, `claude-opus-4-5-20251101`
- Sonnet: `claude-sonnet-5-6`, `claude-sonnet-5-5`, `claude-sonnet-5`, `claude-sonnet-4-6`
- Haiku: `claude-haiku-5-5`, `claude-haiku-4-5-20251001`

Two of the IDs end in a date, `claude-opus-4-5-20251101` and `claude-haiku-4-5-20251001`.